**Q: Which parameter turns on context awareness for Claude Haiku 4.5? I can't find one.**

There isn't one. Context awareness, the model's tracking of its remaining context window, is automatic on Claude Haiku 4.5 and Claude Sonnet 4.5, the only models that have it. The Claude API injects the tags, and you never send them yourself. The system prompt of every request receives the total, 200k tokens on both models:

```xml
<budget:token_budget>200000</budget:token_budget>
```

After each tool call, the API adds an update on remaining capacity:

```xml
<system_warning>Token usage: 35000/200000; 165000 remaining</system_warning>
```

Both examples show what the API supplies to the model, so leave them out of your own prompts. Claude Sonnet 4.5 is retired on Anthropic-operated platforms.